**How far back does Claude's prompt cache search from a breakpoint?**

Twenty blocks. For each breakpoint, which is a block marked with `cache_control`, the system tests no more than 20 positions for a matching cache entry, and the breakpoint block is position number one. This range is called the lookback window. A breakpoint on block 35, for instance, covers blocks 35 down to 16.

When the window turns up no match, the search ends there, unless the request has another explicit breakpoint. In that case checking resumes from that next breakpoint, which has a 20-position window of its own.